**Fork mode and waiting for subagents in Claude Code**

Fork mode is a Claude Code setting that is on by default. In an interactive terminal session, in VS Code, and in desktop app sessions on your machine, it has to be turned off before Claude can wait for a subagent to finish; setting `CLAUDE_CODE_DISABLE_BACKGROUND_TASKS` to `1` is the alternative. With `claude -p` and the Agent SDK, no such change is needed: Claude can wait on its own judgment or when you ask.